Claude skills are reusable instructions that encode a team's playbooks and standards. In Microsoft Word, according to Anthropic, they handle drafting, redlining and clause-by-clause comparisons against a legal team's playbooks, tracking every change and explaining the reasoning behind it. They also take on the rote work between turns: scrubbing internal comments before a draft goes to the counterparty, running a final formatting check on an execution copy, and pulling fallback language from approved playbooks.